An IT administrator named Ingrid has been asked to give 200 employees access to Claude in Slack. She starts drafting a rollout plan with per-laptop installation steps and a help desk queue for people who get stuck.

Most of that plan is unnecessary with Claude Tag, the product that brings Claude into Slack channels on Team and Enterprise plans. Setup happens at the organization level: the company pairs its Slack workspace with its Claude organization, and an Owner in the Claude organization runs the setup. After that, end users have nothing to install. An employee hands Claude a task by mentioning `@Claude` in any channel that Claude is in, and the reply appears there. Ingrid's announcement to staff can simply say which channels have Claude and how to mention it.